**Q: To get rid of an inbox in Zoom Contact Center, I just send DELETE to `/contact_center/inboxes/{inboxId}`, don't I?**

Not according to the endpoint inventory in the Zoom plugin for Claude, which lists no DELETE on that single-inbox path. There, `/contact_center/inboxes/{inboxId}` takes only GET to get an inbox (`getInbox`) and PATCH to update one (`inboxUpdate`).

Deletion appears on the collection path instead. In the Zoom Contact Center API, `/contact_center/inboxes` takes DELETE to delete inboxes (`inboxesDelete`), along with GET to list inboxes (`listInbox`) and POST to create an inbox (`inboxCreate`).

```
GET    /contact_center/inboxes
POST   /contact_center/inboxes
DELETE /contact_center/inboxes
GET    /contact_center/inboxes/{inboxId}
PATCH  /contact_center/inboxes/{inboxId}
```